**Q: I figured every request to a given model counts at one flat rate against our spend cap in Claude for Government, however long the prompt is. Am I wrong?**

For some models, yes. Claude for Government release 2026.10.07.1 changed usage limits, spend caps and usage pages to count requests with long prompts at a model's higher price for them. This applies only where the model has such a price. On a model that does, a long-prompt request is counted at the higher rate against members' usage limits and against the spend cap, and the usage pages show it the same way.